The Legal Productivity Plugin, Anthropic's plugin for in-house legal teams, works best when it is connected to a team's existing tools via MCP (Model Context Protocol). Its pre-configured MCP servers include Slack, Box, Egnyte, Atlassian and Microsoft 365. The full list of supported categories and options is kept in the plugin's CONNECTORS.md file.